Dana's platform team uses Claude Fable 5.1 at its default for an agent that resolves issues in internal libraries. She needs to cut spending, wants to stay in the Fable family, and assumes a cheaper setting means fewer issues resolved.

A newer model at lower effort can improve both numbers. Effort is the setting that trades cost against intelligence. On 463 problems of Anthropic's SWE-bench Pro subset (scores not comparable to the public leaderboard), Claude Fable 5.2 at `low` solved 94.6% for $0.39 per solved task. Claude Fable 5.1 at its default `high` solved 92.4% for $1.17. The newer model solved more tasks for about a third of the cost.

Dana should check the data retention requirements that come with Claude Fable 5.2, then run it at `low` on her own issues and compare cost per solved issue with her Fable 5.1 baseline.